A warehouse team is building an agent that clicks through a label-printing program. Their developer wonders what a click should report back, and has drafted a "click succeeded" message for each action.

The draft is unnecessary with the computer toolset, which is in beta in the Claude Python and TypeScript SDKs. In the driver, the class that operates the desktop, every tool except `screenshot`, `zoom`, and `cursor_position` returns either nothing or one line of text. Claude always reads a short confirmation, such as `Clicked.` If the tool returns a line, Claude reads it after the confirmation, in a text block of its own.

A plain click can therefore return nothing. In this TypeScript method, `display` is the team's own desktop wrapper:

```typescript
protected override async left_click(
  ctx: BetaToolsetCallContext,
  input: BetaComputerLeftClickInput
): Promise<void> {
  await this.display.click(input.coordinate, input.text); // Claude reads "Clicked."
}
```